The Print.com connector for Claude is published by Print.com BV and listed on the Claude marketplace. It brings Print.com's online-print platform into Claude, so that a user can work with the platform through natural conversation. Inside a Claude chat, the user can browse the product catalogue, configure a print product, price it, get shipping estimates and manage Print.com orders. None of these steps requires leaving Claude.